A developer building a due-diligence assistant for a venture fund finds that one agent reads a target company's repositories one after another and takes too long. She wants Claude to divide the job and have several agents work at once.

Anthropic's orchestration mode example for the Claude API handles this with a custom tool named `Workflow`. The tool splits a large task into independent subtasks, runs them as parallel agents, and collects their results. Her application defines and implements it. The input is a single required property, `subtasks`, an array of prompt strings. In Python, with the description shortened:

```python
WORKFLOW_TOOL = {
    "name": "Workflow",
    "description": (
        "Orchestrate a multiagent workflow: split a large task into independent subtasks "
        "and run them as parallel agents, then collect their results."
    ),
    "input_schema": {
        "type": "object",
        "properties": {
            "subtasks": {
                "type": "array",
                "items": {"type": "string"},
                "description": "Independent subtask prompts to run as parallel agents",
            }
        },
        "required": ["subtasks"],
    },
}
```

Each string becomes one subagent's assignment.